A single client matter can depart from the practice's usual playbook, and Anthropic's AI Governance plugin (ai-governance-legal, in the claude-for-legal repository) gives such departures a place in that matter's own file. The sample departures concern a limitation-of-liability cap of 24 months where the house standard is 12, a relationship-preserving tone toward a counterparty that is a strategic partner, and English rather than Delaware governing law. Each deviation from the practice-level playbook holds for that one matter and no other. They are written under "Matter-specific overrides" in the matter-workspace skill's `matter.md` template.